**Every Claude Academy enrollment has an email on it, right? I was going to join on that.**

No, and the user ID is the safer join key. In an enrollment from the Admin API, the `actor` object says who enrolled. For a member, `actor.type` is `user_actor`, and only that type carries these two fields:

- `actor.user_id` is the member's user ID, identical to the one that the List members endpoint returns.
- `actor.email_address` is the member's verified email address. It's `null` when the member has none.

So the email can be missing even for an ordinary member. Anthropic can also introduce further actor types, which means your code should confirm that `actor.type` equals `user_actor` before it reads either field. Then match `actor.user_id` against your List members results.